**Background note: Claude as described in mid-2024**

The Claude Cookbook guide "Retrieval augmented generation", published on July 2, 2024, tested its system with questions drawn from the Claude documentation of that time. The reference answers give a dated picture of how Claude was trained, what had recently shipped and how developers steered its output.

On training, the evaluation set distinguished two stages. The pretrained model underlying Claude is not inherently good at answering questions or following instructions. The final version offered through the API went through fine-tuning and RLHF (reinforcement learning from human feedback), which made it more helpful and capable.

Two release dates appeared among the answers:

- On May 10, 2024, Anthropic introduced the Prompt Generator, a tool that helped users create prompts tailored to specific tasks.
- On June 20, 2024, Claude 3.5 Sonnet became available, and the Artifacts feature arrived on the same day.

Claude 3.5 Sonnet had a second part in the guide: it served as the judge that graded answers in the recorded evaluation, while Claude 3 Haiku generated them.

One prompting technique in the set was prefilling, in which the developer writes the opening of Claude's response. With the Claude 3 and 3.5 models of that period, starting the response with `{` caused the model to omit any preamble and produce a JSON object straight away. Programs could parse that shorter output more easily.